The board-minutes skill in Anthropic's corporate-legal plugin has Claude confirm or fill in four pieces of metadata once the meeting is identified. These are the meeting type (full Board of Directors or a named committee), the date and time, the location or platform (in-person address, Zoom, Teams or telephonic), and whether proper notice was given or waived. On the last point the skill remarks that a waiver of notice is a common exhibit.